A backend developer notices that Claude Code in her terminal can `curl` any address, although her company restricts network access through the Enterprise Admin Console and her terminal sessions follow those console settings. She asks the platform team why.

The team finds that every entry in `allowedEgressHosts`, the egress allowlist for Claude Desktop on third-party (3P), is an object, such as `{ "host": "$packageManagers", "surfaces": ["claude", "code"] }`. Object entries work in Claude Desktop 20.3155.0 or later, but Claude Code in the terminal doesn't get them. When the list holds only objects, it doesn't turn on the sandbox there, and shell commands can reach every host. To limit terminal shell commands, the team lists hosts by name:

```json
["docs.example.com", "*.example.corp"]
```